An advisor has worked with the same family for many years and suspects that useful hints about taxes or inheritance are scattered through old conversations he no longer remembers in detail. He wants help finding them before the family's next review.

Zocks, a plugin in the Claude marketplace, is aimed at this kind of problem. According to its listing, Zocks gives Claude access to client context such as meeting insights and the goals and concerns captured in each interaction. With that context, the listing says, Claude can analyze client history to surface tax considerations, estate planning signals and other client-specific insights. The listing describes these as things "advisors may want to explore further." For this advisor, whatever Claude surfaces about the family would be a set of topics to look into himself.